**Code review: a Claude Code plugin that installs its dependency in a Setup hook**

The change under review makes a plugin install its npm packages from hooks on the `Setup` event, the Claude Code lifecycle event for one-time preparation. It registers a `type: "mcp_tool"` hook for the install and a command hook that prints this JSON when the packages are missing:

```json
{
  "continue": false,
  "systemMessage": "Dependencies are not installed"
}
```

**Comment 1: many launches won't trigger the install.** `Setup` fires only with `--init-only`, or with `--init` or `--maintenance` in non-interactive mode with `-p`. Since it doesn't fire on every launch, the plugin can't depend on `Setup` alone for something it needs in order to work.

**Comment 2: the MCP tool hook is dead code.** On `Setup`, Claude Code runs hooks of `type: "command"` and nothing else. A `type: "mcp_tool"` hook there is skipped every time.

**Comment 3: the guard stops nothing.** Claude Code discards a `Setup` hook's JSON output fields, including `continue`, `systemMessage` and `hookSpecificOutput.additionalContext`, regardless of exit code. A nonzero exit won't help either, because `Setup` hooks can't block and execution carries on.

**Requested change.** Check for the dependency on first use and install it on a miss. A hook or skill can test for `${CLAUDE_PLUGIN_DATA}/node_modules` and run `npm install` when that directory is absent.

**Question for the author.** Will this plugin ship through a marketplace? If so, the check may be unnecessary, because Claude Code automatically installs eligible Node.js package dependencies when it caches the plugin.